Before sending an apology to a wholesale client, Ingrid rereads it. It blames the warehouse system, says "Mistakes were made", promises to "leverage" new tools, copies six colleagues and has four exclamation marks.

Anthropic's customer-support plugin includes the `/draft-response` skill for drafting customer replies, and its list of things not to do catches all of this. The skill says not to use corporate jargon or buzzwords such as "synergy", "leverage" and "paradigm shift". It rules out deflecting blame to other teams, systems or processes, and using passive voice to avoid ownership, with "Mistakes were made" as its example. Unnecessary caveats or hedging that undermines confidence are also out. People should not be CC'd unnecessarily, so only those who need to be in the conversation are included. Exclamation marks are limited to one per email at most, if any.